**Q: I run `claude --bare` in scripts. Did something change? My usual MCP servers aren't showing up, and long commands just die now.**

Yes, Claude Code 2.1.286 (September 30, 2026) changed the `--bare` flag in ways that explain both. After that release, `--bare` connected only the MCP servers named on the command line, so a server you don't name there isn't connected. It also sent the model no system reminders and started no background tasks.

The dying commands are part of the same change: under `--bare`, a shell command that reached its timeout was stopped instead of being moved to the background. Name each MCP server your script needs on the command line, and run `claude --version` to confirm which version you have installed.